Runway Dev is a plugin listed in the Claude marketplace on claude.com. It gives guidance for integrating generation features through the Runway API and Runway's official SDKs (software development kits). That guidance covers three kinds of generated media: video, image and audio. Alongside the integration guidance, the plugin can connect to a user's Runway Dev account.